Version 1.2.0 of the google-cloud-sdk package in Anthropic's TypeScript SDK was released on 2026-12-09. Its one listed feature was support for importing `package.json` from each package. It followed version 1.1.0 (2026-10-22), which had added API support for message threads, in the anthropics/anthropic-sdk-typescript repository where the package is maintained.